**A colleague told me the campaign-analyst part of Hermoso Ads Reporting looks at the past month of results. Is that the right window?**

Not quite: the window is the last 14 days. In Hermoso AI's Hermoso Ads Reporting plugin for Claude, `campaign-analyst` is the component meant to read a paid-ads account the way an analyst would. It takes the last 14 days of campaign results from your connected ad accounts and sorts them into four kinds of guidance: what to scale, what to pause, what to fix and what to test. Because the plugin is read-only, it tells you what to pause without pausing anything itself.